**Key rotation and `axt-verify`: config change or nothing to do?**

Neither. It is an upgrade. `axt-verify`, Anthropic's open-source verifier for the Access Transparency transparency log (in beta), carries its trusted log signing keys inside the binary. Every release includes one or more keys taken from Anthropic's published key fingerprints, the table that lists which key signs the log on which dates. Because of that, the tool never asks the Compliance API which key it should trust.

When Anthropic rotates a signing key, install the release that contains the new key on the switch date:

```bash
go install github.com/anthropics/axt-verify/cmd/axt-verify@latest
```

You can see which release you are running with `axt-verify version`.